**Q: Our dashboard labels every `Local session not found.` as "expired by retention." Accurate?**

Only sometimes. The Claude Compliance API sends that one 404 message for four different situations involving a local session (one run on a user's machine), and the response doesn't say which applies:

- The ID isn't a session in an organization your key can read, which includes IDs belonging to another parent organization.
- No such session ever existed.
- Zero data retention is in effect for the session.
- All of the session's activity has aged past the retention period that applies to the organization that ran it.

Your label describes just the last case. Something neutral such as "not readable" fits all four, since the error body can't support anything more specific.